Appointment Booking for GoHighLevel, a plugin in the Claude marketplace, reaches further than its name suggests, according to its listing. The listing says users get all MakeBox tools for GoHighLevel, "not only appointments." It puts the total at more than 700 actions, covering contacts, conversations, deals, workflows, invoices, emails, social posts, AI agents and more.